**`review_date` in an attestation activity**

`review_date` holds the end date that was saved for a Security posture attestation. It belongs to the attestation activity, not to the response of `GET /v1/compliance/organizations/{organization_id}/security_posture` in the Claude Compliance API, which contains no end date. The attestation is not in effect from 00:00 UTC on that date, so the end date itself is already outside its period of effect. When reading the security posture response, rely on the attestation's `state` field to decide whether it is in effect.